# How to make a member a Claude Tag admin

On the Enterprise plan, an Owner can let a colleague administer Claude Tag, Claude's presence in Slack, without handing over the Owner role. The procedure creates a custom role with the **Claude Tag Admin** permission, connects it to a group, and switches the member's role type.

1. **Create the role.** Open **Organization settings > Roles**, select **Add role**, and enter a name.
2. **Grant the permission.** On the **Admin permissions** tab, find **Claude Tag Admin** under **Product controls** and set it to **Can manage**. If the member holds the built-in Admin role today, also set **User Management** to **Can manage** and **Analytics** to **Can view** under **Admin controls**, because step 4 takes them off that built-in role. Make no changes on the **Capabilities** and **Connectors** tabs, and select **Save**.
3. **Assign the role through a group.** Custom roles reach people through the groups they are assigned to. In **Organization settings > Groups**, select **Add group**, name the group, pick the new role under **Roles**, add the person under **Members**, and select **Add group**. If the member already belongs to a suitable group, open the role on the **Roles** page and add that group on the **Details** tab instead.
4. **Set the role type to Custom.** On the **Members** page, change the member's role to **Custom**, since custom roles apply to no other role type. Where an identity provider manages member roles, make this change in the identity provider.
5. **Check the result.** The member should find **Claude Tag** under **Products** in **Organization settings**. A page refresh is the fix when the entry isn't listed yet.